**Why a pull request merged with nobody reviewing it**

When a change lands on GitHub with no human review in a repository that uses an approval policy, two settings come first: whether the check is required in GitHub and whether the policy is enforced or still in observe mode. An optional check or an observed policy allows such merges in Claude Approvals. Fixing both isn't sufficient, since an enforced policy with a required check can still contain settings that let a pull request through, including `seats: 1`, which the author can fill. Anyone who administers the repository should review policy and GitHub settings together ahead of enforcement.